Amara, a field marketer at a company selling into healthcare, watches a friend at another firm pull account changes into Claude and wonders whether she can add the same thing and look through her friend's accounts too. The friend is using the Revealed connector for Claude, and two conditions shape the answer. First, the connector requires a Revealed account, so Amara cannot use it without one. Second, access is scoped to the user's own Revealed workspace and account book. Once Amara has an account and connects Revealed to Claude, the account and signal data that she sees comes from her own workspace and her own book of accounts. Her friend's workspace lies outside that scope, so those accounts would not be available to Amara through the connector.